**Q: Kepler plugin for Claude: where does its data come from?**

The Kepler listing in the Claude marketplace names three kinds of material: SEC filings, earnings transcripts and market data. From these, the plugin produces answers about the financials of public companies, and the listing describes those answers as citation-backed, meaning the figures come with references to where they were found. The scope given in the listing is public company financials, and its example questions involve the tickers AAPL, MSFT and NVDA. To use it, you connect your Kepler account to Claude through the plugin.